Claude Science activity across a Claude Enterprise organization can be measured at three time scales through Get Activity Summaries (`GET /v1/organizations/analytics/summaries` in the Claude API, with a `read:analytics` key). For one day, read `science_daily_active_user_count`. For the rolling 7 days, read `science_weekly_active_user_count`, and for the rolling 30 days, `science_monthly_active_user_count`. An organization whose per-product breakdown is not enabled will not find these optional keys in the response.